Setting `ANTHROPIC_LOG` in the environment turns on logging for the Anthropic Java SDK, the library that Java applications use to call the Claude API. The value `info` enables logging, and the value `debug` produces more verbose logging. In a shell, the variable is exported with one of these two commands:

```bash
export ANTHROPIC_LOG=info
```

```bash
export ANTHROPIC_LOG=debug
```